**Command prints one absolute path, exits 0, finishes fast. Claude Code still fails the plugin install. What else does it check?**

It checks the directory itself. With a `command` plugin source, where a shell command in the marketplace entry prints the plugin directory, the install or update fails in these cases:

- The directory has no plugin content at its top level, such as `.claude-plugin/`, `skills/`, `commands/`, `agents/`, or `hooks/`.
- It is the directory Claude Code was started in, or one of that directory's parents.
- On Windows, the printed path is a UNC network path.
- In copy mode, which is the default `mode`, the directory is larger than 256 MiB or has more than 20,000 entries.

The size limits don't apply with `"mode": "link"`, but Claude Code refuses link-mode plugins on Windows.